When a Claude API request made from Rust is refused and you want a fallback model to take it, the approach depends on the platform. If the platform has server-side `fallbacks`, use that feature. If it doesn't, write your own retry that targets the fallback model. No SDK middleware handles this for you, because the beta Rust SDK, `anthropic`, lacks refusal fallback middleware.